**Q: The agent's output is close but not right. What should my correction look like?**

Say precisely what is wrong and what you want in its place. Anthropic's guide "How to scale agentic coding across your engineering organization" recommends specific feedback on what an agentic coding tool produces, and it contrasts two corrections. The weak one is "fix the validation." The stronger one reads: "The error handling is too generic—add specific validation for email format and password length." According to Anthropic, the second guides improvement better. It identifies the fault (error handling that is too generic) and names the two checks to add, email format and password length.